To seek Anthropic's approval for Enterprise Frontier Safeguards from Claude Platform, you go through three steps in the Verification Portal. First comes signing in with a Console account, picking **Company or organization** if the account is new. Second, you select which organization applies, and third, you click **Start application** and follow the prompts. The page for this beta program's application is https://portal.anthropic.com/programs/efs-application.